Blank cells will appear in any table that lists present and recommended values from the Security posture results of Claude Platform's Compliance API. A control may have no recommendation for the organization; Anthropic's sample response shows this for `allowed_invite_domains`, whose status is `descriptive` and whose `desired_state` is `null`. The present value can be absent as well. Manual controls never report one, and neither does a control for which nothing was read, so in both cases `current_value` is `null`.